**What do I do with `next_page` in a custom-roles response?**

*Listing custom roles for our Claude Enterprise org gives me a `next_page` value. Should I decode it, or increment it like a page number?*

Do neither. `next_page` is an opaque cursor, meaning a value that you hand back without interpreting it. Send it unchanged as the `page` parameter on your next request, and repeat until `next_page` comes back `null`, which marks the end of the list. The Admin API pages group lists (`/v1/organizations/rbac_groups`) and custom-role lists (`/v1/organizations/rbac_roles`) this way. Member and invite lists use ID-based pagination with `before_id` or `after_id`, so a client that reads both kinds of list needs both methods.